A sales coordinator expects her Monday pipeline summary to arrive on the new laptop as it always did, but nothing runs. She had imported her export file from the old device into Claude Desktop on third-party (3P) and confirmed that it was her own.

The recurring job is a scheduled task, and imported scheduled tasks stay off until the user turns them on. Uploaded plugins and saved skills behave the same way, so she turns on each one that she still wants.

If the item isn't on the new device at all, an administrator setting may explain it. Setting one of these keys to `false` keeps that kind of data out of the import:

- `userPluginUploadsEnabled` for uploaded plugins
- `skillCreationEnabled` for saved skills
- `scheduledTasksEnabled` for scheduled tasks